`model` and `disable-model-invocation` are fields in the YAML frontmatter of a Claude Code slash command file. According to the plugin-dev command-development skill, `model` specifies the model, with `sonnet`, `opus` and `haiku` as example values. Setting `disable-model-invocation` to `true` makes the command manual-only. A frontmatter block with both fields looks like this:

```markdown
---
model: sonnet
disable-model-invocation: true
---
```